# How to Wire Up a Zoom Virtual Agent Session in a Host App

This procedure follows the order given by the virtual-agent skill of the Zoom plugin, a Claude plugin for Zoom integrations kept in the anthropics/knowledge-work-plugins repository. The host app is the web or mobile application that embeds the Zoom Campaign SDK (`zcc-sdk.js`).

**Provision first.** Before anything is embedded, provision the bot flow and the campaign/entry configuration. The skill places this at the start of the lifecycle.

**Embed the snippet and configure it.** Add the SDK snippet to the host app and give it runtime config. That config has three parts: `apikey`, `env` and user context.

**Wait, then listen.** Hold off until the Zoom Campaign SDK signals readiness, and only then register the event callbacks, which are the handlers that run when the integration reports something.

**Begin the engagement.** Once the callbacks are registered, start or show the engagement using `open` or `show`.

**Handle the events.** The skill names four events for the host app to react to:

- `open`
- `close`
- `engagement_started`
- `engagement_ended`

The name `open` appears twice in this lifecycle: once among the ways to start or show the engagement, and once among the events the app reacts to.

**Add the mobile step if it applies.** An app that is a mobile wrapper has an additional step at this point, forwarding bridge events.

**Close down.** Finish by ending the session with `endChat` and detaching the event handlers. The skill treats these two actions together as the seventh and final step.